**Linking Claude API spans to a PHP trace over raw HTTP**

*We call the Claude API from PHP with our own HTTP client and have no plans to adopt the Anthropic SDK. I was told that connecting API spans to our OpenTelemetry traces requires the SDK. Are we out of luck?*

You were told wrong. With raw HTTP or another client, you make the connection yourself by injecting the active span's trace context into the request headers. The trace context is the information that identifies your trace and span, and `TraceContextPropagator` writes it into the headers:

```php
use OpenTelemetry\API\Trace\Propagation\TraceContextPropagator;

TraceContextPropagator::getInstance()->inject($headers);
```

The variable `$headers` holds the headers for your Claude API request. Run the injection while your own span is active, since the context comes from the active span, and then send the request with those headers.